Files from an encrypted code execution result are missed if the collecting loop sits inside the `"code_execution_result"` case only. With the Anthropic Go SDK, place that loop below the whole type switch of a `CodeExecutionToolResultBlock`. A `BashCodeExecutionToolResultBlock` is arranged differently, with the loop nested in the `"bash_code_execution_result"` branch. Both loops range over the same doubled path, `b.Content.Content`, whose entries each hold one `FileID`.

```go
case anthropic.CodeExecutionToolResultBlock:
    switch b.Content.Type {
    case "code_execution_result":
        fmt.Println(b.Content.Stdout)
    case "encrypted_code_execution_result":
        fmt.Println(b.Content.Stderr)
    default:
        fmt.Println(b.Content.ErrorCode)
    }
    for _, output := range b.Content.Content {
        fileIDs = append(fileIDs, output.FileID)
    }
```